# Side by side: the CA certificate and the server certificate of an MCP tunnel

An MCP tunnel on Claude Platform (research preview) relies on two certificates. The certificate authority (CA) certificate is registered on the tunnel. The server certificate is the one that the tunnel proxy presents during inner TLS. The rules below apply only when you issue these through your own PKI.

| Aspect | CA certificate | Server certificate |
| --- | --- | --- |
| Where it goes | Uploaded with `POST /v1/tunnels/{tunnel_id}/certificates` | Presented by the proxy |
| Key identifier | `SubjectKeyIdentifier` present | `AuthorityKeyIdentifier` present and matching the CA's `SubjectKeyIdentifier` |
| Usage | `KeyUsage` includes `keyCertSign` | `ExtendedKeyUsage`, if present, includes `serverAuth` |
| Position in the chain | `BasicConstraints` with `CA:TRUE`, marked critical | Signed directly by a registered CA |

## What they share

Key strength rules are identical for both. An RSA key must be 2048 bits or larger, an ECDSA key must be P-256 or larger, and the signature must use SHA-256 or something stronger. Each certificate also has to be within its validity period.

## Where they differ

The upload has format limits: one certificate, PEM-encoded, no larger than 8 kB. A tunnel holds as many as two active CA certificates at a time, which makes zero-downtime rotation possible.

For the server certificate, the chain is exactly one link long. Intermediates are not allowed, so the CA that signed it must itself be registered on the tunnel. `ExtendedKeyUsage` is optional, but a certificate that has the extension and lacks `serverAuth` does not meet the requirements.